**Is the prompt behind Claude Fable 5 in the Claude apps secret, or can I read it somewhere?**

You can read it. Anthropic publishes the system prompt that Claude Fable 5 uses on claude.ai and in the Claude apps. It appears in the system prompts section of the release notes in the Claude Platform documentation, and this link goes to the Claude Fable 5 entry:

https://platform.claude.com/docs/en/release-notes/system-prompts/overview#claude-fable-5

Keep the scope in mind: the published text is the prompt for claude.ai and the Claude apps. Check the model name as well, because Claude Fable 5 (model ID `claude-fable-5`, released June 9, 2026) is a legacy model, and Claude Fable 5.2 is the current Fable model.